**New to model upgrades here. What is the very first thing to do to switch my Messages API code to Claude Opus 5.6?**

Begin by confirming that the platform you call Claude through offers Claude Opus 5.6. Once you know it does, change the model ID in your requests to `claude-opus-5-6`. Then update anything else in your stack that has to recognize the model, whether that is an SDK, a framework, or a gateway. These steps apply no matter which model you are leaving.

Don't treat the new ID as the whole job. If the model ID is the only thing you change, requests that succeed on your current model can come back with a 400 error on Claude Opus 5.6.